Lena is writing an export of her university's federated access rules for Claude. She assumed that pages were numbered and planned to request page 2, page 3 and so on until the results ran out.

List Federation Rules in the Claude API (`GET /v1/organizations/federation_rules`) pages by cursor instead. Each response includes `next_page`, an opaque string that Lena should copy without trying to interpret or build it. She sends that value as the optional `page` query parameter on the following request:

```
GET /v1/organizations/federation_rules?page=<next_page from the previous response>
```

Her first request omits `page`. After each response she checks `next_page`: a string means there is another page to fetch, and null means no more results, so the loop ends. Every request carries an OAuth access token with the `org:admin` scope, as Admin API keys are not accepted.